`request.metadata.user_id` changes meaning in a Transcript of a message from a Claude Managed Agents session. A Transcript is the readable message copy attached to a Safety Case in Enterprise Frontier Safeguards (beta), and for these sessions the field holds the session's ID (`sesn_...`) instead of your own user ID. The same Transcript has `request.model` set to `claude-managed-agents` and `response` set to `null`. Don't parse `request.messages`, since it contains placeholder text and the wording can change.